A contracts manager spends most days redlining supplier paper in Microsoft Word and wants an AI reviewer's suggestions to land in the document itself, not in a separate chat window. Anthropic's claude-for-legal repository was written with that habit in mind, on the view that lawyers live in Word and Excel. Every skill in it that touches a contract is authored to run in the Claude for Word sidebar, and its output mode is tracked changes.

The skills covered are `commercial-legal:review` (vendor agreements, NDAs and SaaS subscriptions), `commercial-legal:amendment-history`, `ip-legal:ip-clause-review`, `ai-governance-legal:vendor-ai-review`, `privacy-legal:dpa-review`, and the diligence extraction in `corporate-legal`. For an incoming supplier agreement, the manager would use `commercial-legal:review` from the sidebar and receive the edits as a markup. That markup is a draft for attorney review, not legal advice.